Lucía has installed Anthropic's plugin-dev toolkit for building Claude Code plugins and has two things to build: a shortcut her analysts can type, and a helper that works on its own. She wonders how to word her requests so the right guidance loads for each. The toolkit's skills list trigger phrases for this purpose. The command-development skill, which handles slash commands, lists "create a slash command", "add a command", "command frontmatter", "define command arguments" and "organize commands". The agent-development skill, which handles autonomous agents, lists phrases such as "create an agent", "add an agent", "write a subagent", "agent frontmatter" and "autonomous agent". For the shortcut Lucía can ask to create a slash command, and for the helper she can ask to create an agent.